**How is major versus minor decided for a breaking change?**

*Curious about the logic. I always thought any incompatibility automatically means a major bump. Does Anthropic's .NET client weigh anything else?*

It weighs practical impact. The Anthropic C# SDK generally follows SemVer, where incompatible changes go into major versions, but a backward-incompatible change that isn't expected to impact the vast majority of users in practice may be released as a minor version instead.

"Vast majority" isn't "everyone", so a small group of applications can still be affected by a minor release of the `Anthropic` package, and yours could be among them. A second, separate test concerns what is changing: library internals that are technically public but not intended or documented for external use may also change incompatibly in a minor version.